**I've done plenty of rollbacks on other systems. For self-hosted Claude Managed Agents, is there anything to handle before I shut the new release down?**

Yes. Start with `CHANGELOG.md` in the new release's archive, and check it for extra work needed to go back from each release. Next, list the settings you've added since the upgrade and look up each one's rollback steps in the documentation that comes in the new archive. Some settings have to be undone while the new release is still running; TLS for the egress gateway is one example. Keep a record of each thing you undo.